**Is there one fixed size above which `"oversized_image": "error"` fires on the Claude API?**

*I'm also using the server-side fallback beta. Could a fallback hand my screenshot to a model in shrunken form?*

No single threshold exists. When an image block in a Messages request sets `"transformations": {"oversized_image": "error"}`, the check depends on the limits of each model named in that request. Take a 1920×1080 screenshot: a standard-tier model rejects it and reports 1456×819 as the target, while the same file is within the high-resolution tier's limits.

On fallback, the guarantee holds across all modes of that beta. An image marked `"error"` is never delivered to a model resized.